**Q: Does Claude for PowerPoint only make new slides, or can it explain a deck I didn't write?**

It can read an existing deck as well as build one. Claude for PowerPoint is able to read an entire presentation and summarize the argument that the presentation makes, slide by slide. If you inherit a long strategy deck from another team, you can ask the add-in to summarize its argument, and Claude walks through the case that the deck builds from one slide to the next.